**Q: New to legal tech here. What does Thomson Reuters actually do, and which of its products should I know?**

Thomson Reuters is a global content and technology company that has been building content and technology for professionals and institutions for more than 175 years. As Anthropic's July 8, 2026 article on the company describes it, Thomson Reuters now builds AI for legal, tax, accounting, compliance and other high-stakes professional workflows. Three product names matter on the legal side. Westlaw and Practical Law are reference tools for legal research and practical guidance. CoCounsel Legal is the company's professional-grade legal AI platform.